**Code review: a Python script that totals Claude Enterprise per-user cost**

The script calls the legacy `GET /v1/organizations/analytics/user_cost_report` endpoint through the `requests` library. It needs a Claude Enterprise plan and a key with the `read:analytics` scope. `URL` and `HEADERS` hold the endpoint address and request headers.

```python
params = {"starting_at": "2026-09-01T00:00:00Z"}
total_usd = 0
while True:
    body = requests.get(URL, headers=HEADERS, params=params).json()
    total_usd += sum(float(r["amount"]) for r in body["data"])
    if not body["has_more"]:
        break
    params = {"page": body["next_page"]}
```

**Units.** `amount` is a decimal string in fractional cents, such as `"41280.000000"`, so `total_usd` comes out 100 times too large. It is also post-discount and pre-credit; `list_amount` holds the pre-discount price.

**Dropped parameters.** The `next_page` cursor belongs in `page`, but the other parameters must stay unchanged, and the last line discards `starting_at`.

**Expired cursors.** After a data refresh the cursor can expire, and the request returns HTTP 410. The loop has to restart from page one.

**Open-ended range.** Data past the `data_refreshed_at` watermark is incomplete. Set `ending_at` to that value or earlier.

```python
from decimal import Decimal

def total_usd(starting_at, ending_at):  # ending_at <= data_refreshed_at
    base = {"starting_at": starting_at, "ending_at": ending_at}
    params, cents = dict(base), Decimal(0)
    while True:
        resp = requests.get(URL, headers=HEADERS, params=params)
        if resp.status_code == 410:
            params, cents = dict(base), Decimal(0)
            continue
        resp.raise_for_status()
        body = resp.json()
        cents += sum(Decimal(r["amount"]) for r in body["data"])
        if not body["has_more"]:
            return cents / 100
        params = {**base, "page": body["next_page"]}
```

For new work, prefer `GET /v1/organizations/analytics/cost`.